**Text alternatives for charts on the Analytics page**

Text alternatives were added to the charts on the Admin Console's Analytics page in Claude for Government release 2026.08.25.2. They gave screen readers two abilities: announcing each chart by its name, and reading the chart's plotted values as a table. The change concerned the charts on the Analytics page specifically.